**Q: Linux, stdio MCP server under Claude Code. Which signals at shutdown, and what timing?**

Expect up to three signals, in the same order on Linux and macOS, when Claude Code disconnects the local server process (for example, as your session ends):

1. `SIGINT` arrives first.
2. `SIGTERM` follows if the process is still running 100 milliseconds later.
3. `SIGKILL` comes after a further 400 milliseconds.

That adds up to 500 milliseconds between the first signal and the forced stop. If your server saves state or deletes lock files on exit, handle the signal and complete the work within that time. Windows uses a different method: Claude Code closes the server's stdin there.